Halfway through a backup test, `pg_restore` stops with an error. The developer, who runs a code-review service on self-hosted Claude Managed Agents on Kubernetes, was loading the backup into a second database called `<database>_restored`. He wonders whether he can simply rerun the load on top of whatever landed there.

On Kubernetes, a retry starts from a fresh database. Fix the cause of the error, then drop the second database:

```sql
DROP DATABASE <database>_restored;
```

Repeat both earlier steps. As database administrator, connected to `postgres`, create it again:

```sql
CREATE DATABASE <database>_restored OWNER <role>;
```

Then load the backup once more:

```bash
age -d -i cma-backup.agekey cma_server-<old-version>.dump.age \
  | PGSSLMODE=require pg_restore -d '<connection-string-for-restored-database>' --no-owner --exit-on-error
```

Once the test is over, he removes the second database as the database administrator with that same `DROP DATABASE` statement.